The unified HIPAA configuration makes these features unavailable to a Claude Enterprise organization moving from chat only, and no setting turns them on:

- Cowork in the cloud, Dispatch
- Claude Code Review, Claude Security, Claude Tag
- Self-hosted environments, MCP tunnels (including existing ones)
- Web fetch in Claude Code
- The built-in browser, "Skip all approvals" mode
- Claude Code usage and GitHub analytics, Channels
- The plugin directory, team memory, and memory sync in Claude Code
- Export of Cowork and local sessions

Chat, Projects in chat, web search, and Research keep working. Claude Code in the terminal stays available with these limits.